**More freedom in dev, less in production**

Claude Code can deploy to development with no approver at all. Staging is stricter: a release either waits for the engineer or proceeds because it came from the pipeline on main after an approved merge. Production is tightest, since its allowlist holds just `status` and `rollback`, and a release needs the release manager's sign-off via the change ticket before it is let through. These three tiers are all decided by one PreToolUse hook attached to the MCP `release` tools.